**Q: I'm writing a script that adds values to one of our project tag keys with the Claude API, and it may well send a value that's already on the list. What happens then? And what if that value was archived?**

The call involved is the beta Add Project Tag Value endpoint, which adds a value to a tag key's list:

```
POST /v1/organizations/apps/project_tag_keys/{project_tag_key_id}/values
```

When the value is already on the list, the endpoint returns it unchanged. That applies to archived values too: an archived value stays archived, and adding it again does not unarchive it. Your script should therefore check `archived_at` in the response, because getting the value back doesn't tell you by itself whether it is archived.